# Design Note: Three Ways Claude Changes Existing Files

Claude's file creation feature edits files as well as producing new ones. Three editing modes serve different purposes, and they differ mainly in how the change reaches the file.

## Batch editing with context

Claude can update Word documents, PDFs, Excel sheets and PowerPoints in one pass while each keeps its original formatting. The find-and-replace takes context into account instead of swapping every match. In one demonstration, Claude:

- left "Acme Inc." formal in legal sections and shortened it to "Acme" elsewhere,
- changed "Customer Success" to "Customer Experience" except in job titles,
- converted Euro prices to USD with proper calculations while preserving historical data.

This mode fits changes that are already decided and need to be applied across many files, exceptions included.

## Redlining

To redline a document is to mark it up for review. Claude does this by leaving suggestions and comments, much as a colleague would. The author stays in control and accepts feedback only where it is wanted, which suits drafts whose changes are still open to judgment.

## Adding visuals

The third mode inserts imagery. Claude can batch add images, such as watermarks, to a range of file types; slides uploaded for this purpose come back watermarked and ready for clients. It can also generate a GIF, for instance revenue growth graphed from an Excel file, and build it into a presentation. For plotted charts, Claude graphs with matplotlib when given a request like "Plot monthly revenue for Q3 2024 using matplotlib. add a trend line and highlight the highest month."